A registrar at a community college, Mei, publishes enrollment paperwork in several shapes: a web page, Word instructions and a fillable PDF form. A student has told her that the form is hard to complete without sight, and Mei wants the problem confirmed and corrected.

The piece that fits is accessfy-audit, a component of the Accessfy Accessibility Checker – WCAG 2.2 plugin in the Claude marketplace. It uses the Accessfy tools to look for WCAG 2.2 accessibility problems in web pages, HTML, Word/PDF documents and PDF forms, so each of Mei's formats is on its list. Its work goes beyond detection. A detected problem is called a finding, and accessfy-audit can get proof for one. It can also simulate a screen reader, save reports and fix problems.